**npm version and wrapper scripts for Claude Code plugins**

Two things deserve a check when a Claude Code plugin sourced from npm runs into trouble with npm itself. One is the version: npm should be 7 or later on Node.js. The other is any script that stands in front of npm, which has to forward the `NODE_OPTIONS` value handed to it. Meeting both conditions is the remedy when Claude Code reports `npm did not load the script that saves it` for such a plugin.